A head of accounting lets a new hire pull reports through Claude Code. He wants to know whether a casual "give me the ledger" could change the company's books, and what Claude assumes when details are missing.

The tres-report-create skill in the TRES Finance plugin is a read/export skill, and it tells Claude never to run mutations that modify TRES platform data. Before triggering anything, Claude always confirms the report type, and the date range if that report requires one. Unless the user specifies otherwise, `currency` defaults to `"usd"` and `outputFormat` to `"CSV"`. A ledger request with no dates therefore prompts a question about the period, then produces a CSV in US dollars. Claude also never truncates or shortens transaction hashes, addresses, report IDs or `identifier_In` values; it shows and passes them in full.